Nothing refuted or unresolved may enter the counts; such items get a separate record. For a candidate or a claim about a gate patch to be reported, a clean agent, one that sees none of the reasoning behind the claim, must confirm it. Each proven candidate must also carry a classification on authentication, interaction, configuration gating and protocol session state depth, the four reachability axes. These are conditions on the "Done when" checklist of Default Attack Surface Reduction, stage 1 of the attack-surface-analysis skill in Anthropic's Claude Security plugin.